Step 3 of `tres-erp-rule-suggestions`, a skill in the TRES Finance plugin for Claude Code, is internal analysis. Claude reads all files in `data/<org_name>/` and builds its understanding without dumping a wall of text on the user. The checklist has six items: verified asset classes with exact names, never invented or guessed; tags grouped by purpose; available accounts grouped by type, with UUIDs noted; existing rules' coverage, gaps and naming convention; wallets grouped by purpose; and the mapping of which wallet holds which verified assets.